**Textbook passage: one stream, many kinds of event**

A session in Claude Managed Agents reports its activity as a sequence of events. The Anthropic Java SDK reads that sequence over server-sent events (SSE) through `streamStreaming`, a method under `client.beta().sessions().events()` that takes the session ID. The returned stream is declared in a try-with-resources statement.

Events of every kind travel on the same stream, so the client sorts them itself. The SDK offers pairs of methods for this purpose. A predicate whose name begins with `is` says what kind of event has arrived, and an accessor whose name begins with `as` gives access to its fields. `isAgentMessage()` pairs with `asAgentMessage()`, `isAgentToolUse()` with `asAgentToolUse()`, `isAgentMcpToolUse()` with `asAgentMcpToolUse()`, and `isSessionStatusIdle()` with `asSessionStatusIdle()`. Two more predicates, `isSessionError()` and `isSessionStatusTerminated()`, recognize errors and termination.

An agent message holds a list of content blocks. Calling `text()` on a block yields a value only when the block carries text, so `ifPresent` selects what to print.

```java
try (var stream = client.beta().sessions().events().streamStreaming(session.id())) {
    // send the user message here
    for (var event : stream) { // Java SDK 3.3.0+
        if (event.isAgentMessage()) {
            event.asAgentMessage().content().forEach(block ->
                block.text().ifPresent(textBlock -> System.out.print(textBlock.text())));
        } else if (event.isSessionStatusIdle()) {
            if (!event.asSessionStatusIdle().stopReason().isRequiresAction()) break;
        } else if (event.isSessionStatusTerminated()) {
            break;
        }
    }
}
```

The loop above has two exits. One is termination of the session. The other is an idle event whose stop reason is something other than `requires_action`. Branches that answer paused tool calls are omitted here for brevity.